**Q: I found two OpenTelemetry timeouts for Claude Code, one for "flush" and one for "shutdown". Aren't they the same thing?**

They are separate environment variables with different defaults, both in milliseconds. `CLAUDE_CODE_OTEL_FLUSH_TIMEOUT_MS` is the timeout for flushing pending OpenTelemetry spans, and it defaults to 5000. `CLAUDE_CODE_OTEL_SHUTDOWN_TIMEOUT_MS` is the timeout for the OpenTelemetry exporter to finish on shutdown, and it defaults to 2000. To double both for every session, add them under `env` in `~/.claude/settings.json`:

```json
{
  "env": {
    "CLAUDE_CODE_OTEL_FLUSH_TIMEOUT_MS": "10000",
    "CLAUDE_CODE_OTEL_SHUTDOWN_TIMEOUT_MS": "4000"
  }
}
```

Relaunch `claude` after saving, since OpenTelemetry monitoring reads its variables once at startup and keeps those values in a running session.